**Decision guide: which study protocol fits the task?**

A study protocol is an instruction for one kind of learning need, given to Claude or another AI assistant that a student has set up as a learning partner. The Claude Academy course AI Fluency for Students offers the examples below. They share one principle: the AI is a coach or tutor, not a substitute player. The student stays in the driver's seat while the AI challenges and supports them, so that knowledge and critical thinking grow stronger, not weaker.

**You are working through a problem.** Use: "Guide me with hints and questions, don't solve it for me."

**You want to review a concept.** Use: "Test my understanding with progressively harder questions."

**An exam is coming.** Use: "Quiz me and explain why wrong answers are wrong (and why correct answers are correct)."

**You are writing.** Use: "Help me develop my own arguments through questioning."

**You have a reading to understand.** Use: "Ask me to explain key concepts in my own words."

**You need to plan your time in general.** Ask the AI to gather information from you about your various commitments, so that you can plan coursework and the other activities you need to complete or attend.

**You are planning one specific assignment.** Ask the AI to help you test your understanding of the assignment brief, so that you are sure what is expected of you.

The two planning protocols answer different questions. The first concerns how coursework fits among your other commitments, and the second concerns what one assignment asks for. These seven are examples, and the course has students develop specific approaches for their own learning needs.